**Q: I'm new to leaving Claude Code alone for hours. Should I spend my prep time polishing the prompt?**

Do something else first: list what Claude will need for the task, then check where each item lives. On a short task you spot a missing file or tool right away and supply it. On a long one, Claude works for hours with whatever it can reach.

The list also helps you choose how to run the task. Remote Control keeps the session on your machine, with your files, MCP servers, and tools available, provided the computer stays on and the `claude` process keeps running. A cloud session runs in a cloud VM from a fresh clone of your repository. Make the same check for any work you hand to Claude and won't be watching.